**Rules for implementing `_browser_state`**

`_browser_state` (TypeScript: `browserState`) is the driver method that reports the browser's state in the beta browser toolset of Anthropic's Python and TypeScript SDKs. The SDK invokes it after every call that returns a result, which includes refused and failed calls. It must list all open tabs, and whenever any tab is open, exactly one must be active. It must also not raise: an exception of any type, `ToolError` included, causes the SDK to raise `ToolsetUsageError`, and the run stops.